**MCP features in Claude Code that depend on feature flags**

MCP events, `claude mcp add --web`, and file transfers to a connector in a local session all become unavailable when Claude Code isn't fetching feature flags from Anthropic. MCP tasks are restricted: they can't be used outside an interactive terminal session, or from a subagent. Skills from MCP servers are off as well, except with Claude Code v2.1.347 or later on a cloud provider where an administrator turned them on.